**Is Ctrl+X in agent view safe for my worktrees?**

*I'm nervous about pressing Ctrl+X on a session in Claude Code's agent view. Some of my worktrees have commits I haven't pushed, and I renamed a branch in one.*

Claude Code 2.1.208 (July 14, 2026) addressed both situations. After that release, Ctrl+X in agent view deleted worktrees whose branch had been renamed, and it never destroyed unpushed commits. When a worktree was kept, the session's row stayed in the list too. One related change matters if you recycle names: a reused worktree name resets to the current base. Check `claude --version` before relying on this, because these behaviors came with 2.1.208.